Plain text is one of the three document types for citations in the Claude API, and it is best suited to simple text documents and prose. The API splits a plain text document into sentences automatically, a step called chunking, so the developer does not divide the text. Citations that point into such a document identify their location with character indices, which are 0-indexed: the first character is at position 0.